The zoom-mcp RUNBOOK is a "5-Minute Preflight" diagnostic checklist in the partner-built Zoom plugin for Claude. It lives at `partner-built/zoom-plugin/skills/zoom-mcp` in Anthropic's knowledge-work-plugins GitHub repository and is meant to be run before using the Zoom MCP (Model Context Protocol) server. Its four checks ask whether the access token is exported, whether tool discovery works, whether the token carries the correct OAuth scopes, and whether Zoom's AI Companion features are enabled.